A workspace admin at a nonprofit has just pasted a GitLab token and saved the form. Before telling the volunteer developers that Claude can see their projects, she wants evidence that the setup took effect.

Claude Tag offers two checks for the GitLab connector. First, GitLab should appear on the **Claude's connectors** tab under **Organization settings > Claude Tag**. Second, she can ask Claude directly:

```
@Claude what can you access from this channel?
```

The reply should include GitLab. Two conditions apply to this test: the message goes in a new thread, and the channel has to be one where the connector is on. An existing thread is a poor place to test, because there a user has to ask Claude to use the service by name, while new threads pick up the connector on their own.